# How well does network infrastructure support MCP's mirrored headers?

SEP-2243, "HTTP Header Standardization for Streamable HTTP Transport," is a Model Context Protocol (MCP) proposal created on 2026-02-04 that has reached Final status. It copies key fields of the JSON-RPC body, such as the method, into HTTP headers like `Mcp-Method`, so that intermediaries can handle MCP traffic without parsing the body. The SEP records the design as accepted; the current MCP specification is authoritative for later changes.

The design depends on existing equipment being able to act on headers, and the SEP surveys that support:

| Category | Support for header-based routing and processing |
| - | - |
| Load balancers | All major ones: HAProxy, NGINX, Cloudflare, F5, Envoy/Istio |
| Rate limiting | 9 of 11 popular solutions |
| Authorization | Kong, Tyk, AWS API Gateway, Google Cloud Apigee, Azure API Gateway, NGINX, Apache APISIX, Istio/Envoy |
| Web application firewalls | Cloudflare WAF, AWS WAF, Azure WAF, F5 Advanced WAF, FortiWeb, Imperva WAF, Barracuda WAF, ModSecurity, Akamai, Wallarm |
| Observability | Most solutions can extract data from HTTP headers |

Infrastructure also decides how large those headers may be. SEP-2243 deliberately caps neither the length of one header value, nor the total size of MCP headers, nor the number of custom headers. Its reasoning is that headers belong purely to HTTP, that HTTP itself (RFC 9110) sets no size limits for them, and that only the operator of a service knows what limit suits the deployment.

Ceilings still exist in practice. Some servers allow 4–8 KB, with Apache at about 8190 bytes, while others such as Cloudflare allow 128 KB.